A recruiter finds that Claude's email drafts sound like her on the office PC and noticeably less so on her travel laptop. She suspects a broken sync.

No sync exists. The Claude for Outlook writing style guide, draft preferences, and scratchpad are not synced between devices and not backed up on any server. They are stored on the device in `claude-mail-style`. The scratchpad still leaves the device, because every message that the user sends to Claude in Outlook includes it.

To clear this data from a device, she opens the add-in's settings and selects "Delete what Claude has learned about my writing" under "Writing style". There are exceptions. The action does not delete memory notes or saved conversations, which can hold scratchpad text, and it cannot delete anything already sent to the model endpoint. In a shared browser profile, data stored under another user's key stays.